**Where GHSA-5474-4w2j-mq4c was resolved in the TypeScript Agent SDK**

The security advisory GHSA-5474-4w2j-mq4c, along with transitive hono advisories, was addressed in the Claude Agent SDK for TypeScript through dependency upgrades. The fix set the `@modelcontextprotocol/sdk` range to `^1.29.0` and the `@anthropic-ai/sdk` range to `^0.81.0`. Anyone checking which SDK release carried these security changes is looking for version 0.2.101.